The Claude Agent SDK provides many elements of production infrastructure for agents through the machinery of Claude Code, Anthropic's agentic coding tool. An agent built with it gets a real filesystem to work in. Session state is persisted locally or on external storage. Observability is exportable through OpenTelemetry into whatever monitoring stack a team already runs.